`feature-risk-assessment` is the Product Legal plugin's skill for a deeper risk assessment of a single feature or product area. It applies when the launch review has found something that needs more than a line item. Its analysis is structured, covering what could go wrong, how likely that is and how bad it would be. Product Legal is listed in the Claude marketplace.